**Q: Counting lines of code seems like a weak way to judge agentic coding. Does Anthropic agree?**

Yes. Anthropic's guide "Scaling agentic coding across your organization" describes lines of code as "a notoriously spotty metric" in its chapter on measuring ROI (return on investment). The guide says teams are going beyond simply measuring lines of code and are finding other ways to quantify the impact of agentic coding. Those ways are both quantitative and qualitative. Its examples include tracking how long standard tasks take before and after adoption, correlating adoption with feature delivery speed, and running developer satisfaction surveys.